Windmill HR, a connector in the Claude marketplace, manages Windmill's pulse surveys, which it also calls pulses. From Claude, a user can create a pulse and schedule it, or send it instantly. Afterward the connector can nudge people who have not responded and analyze the results. An example request given for it is "Send the engagement pulse to the engineering team now."